**Q: Daytona webhook from claude-quickstarts logs `REFUSED` and my session stops. Cause and fix?**

The work item had no per-session secret. Some self-hosted environments do not issue these secrets, and the secret is the only credential that the anthropics/claude-quickstarts Daytona demo normally gives a sandbox. When it is missing, `daytona_webhook.py` force-stops the item and logs `REFUSED`.

To run such items anyway, with the environment key inside the sandbox, set this on the host:

```sh
export ALLOW_ENVIRONMENT_KEY_IN_SANDBOX=true
```

The setting also restores skill downloads, since the skills API only accepts the environment key. The demo's README says to do this only when every session in the environment trusts every other, as the agent can read whatever its sandbox holds.